Whoever holds the storage bucket for an Enterprise Frontier Safeguards (EFS) end customer on Amazon Bedrock should respond to a Safety Case, a file flagging possible misuse, within 7 calendar days of its arrival. Since Cases show up only as files in the bucket, a platform serving Claude on Bedrock learns of new ones by using S3 event notifications.